A freelancer is placing a Zoom meeting inside one box of a real estate agency's dashboard. Before writing setup code, he wants to know the least he must supply and which extras stay off unless he turns them on.

The embeddable option of the Zoom Meeting SDK for Web is Component View, initialized with `await client.init()`. According to the zoom-meeting-sdk-web skill in Anthropic's knowledge-work-plugins repository, its single required option is `zoomAppRoot`, the container HTMLElement. `language` takes a value such as `'en-US'`. Three options default to false: `debug` (debug logging), `patchJsMedia` (auto-apply media fixes) and `leaveOnPageUnload` (clean up on page unload). `enableHD` enables 720p and `enableFullHD` enables 1080p, and the skill notes that those resolutions depend on SharedArrayBuffer.

```javascript
await client.init({
  zoomAppRoot: document.getElementById('meetingSDKElement'),
  language: 'en-US',
  patchJsMedia: true,
  leaveOnPageUnload: true,
  enableHD: true,
});
```